**Q: My tool embeds srt and reads some options from a config file checked into each repo. I suspect the localhost option shouldn't be among them. Am I right?**

Yes. In Anthropic Sandbox Runtime (srt) on Windows (alpha), `network.allowLocalBinding` decides what sandboxed code can reach. An application embedding the library should take that setting only from a source that the machine's user or administrator controls, never from a project's own files. The same rule applies to the decision whether to install with `--allow-loopback`. The library cannot tell where its configuration came from, so keeping project files away from this setting is the embedder's duty.